**Tokens from another tenant reach your MCP server**

Suppose a request to your OAuth-protected Model Context Protocol (MCP) server carries a token from a different tenant, or from an authorization server other than the one you configured. Unless you designed the server to be multi-tenant, the right response is to reject that token. This follows from the practice of accepting only one issuer.